A shipbuilder's internal knowledge tool downloads the entire list of remote Claude sessions on each run, then discards most of it in code. It really needs two things: what changed since the last run, and what belongs to a few chosen projects.

The Compliance API's remote session list gained an option for each. Polling for sessions with new activity arrived on December 3, 2026. It combines `order_by=updated_at` with `updated_at.gte` or `updated_at.gt`:

```
order_by=updated_at&updated_at.gt=<time of last run>
```

This returns only the sessions with activity since the given time.

A few days earlier, on November 30, 2026, the list gained a `project_ids[]` filter that returns the sessions of the named projects. It takes only IDs of projects in the new projects experience, which start with `chan_` and which were in beta for Claude Enterprise organizations. IDs of classic projects don't belong in it.